The J.P. Morgan Asset Management (55ip) connector for Claude can help an advisor prepare for a client conversation. The advisor generates a personalized Tax Transition Proposal, which helps illustrate transition scenarios, that is, ways of moving the client's holdings into a new investment strategy. According to the marketplace listing, the existing workflow also allows the advisor to create a PDF from the results. The capability is for existing 55ip clients only.